**One unfinished request means the batch isn't done**

If 999 of 1,000 moderation requests in a Claude Message Batch have finished, the results still aren't ready, because readiness waits for every request. A developer can check on this from the Console page https://platform.claude.com/workspaces/default/messages/batches, or from code through `messages/batches/retrieve`, the retrieval endpoint. The thing to watch is the batch's `processing_status` field, which begins at `in_progress` and switches to `ended` when the last request has finished processing.